A university IT developer builds a per-department login chart, where each department is its own Claude organization. She narrows her query to one organization's ID and finds that the sign-ins and sign-outs she wanted are missing from the results.

The cause is how the Activity Feed of the Compliance API (`GET /v1/compliance/activities`) treats that filter. A request using `organization_ids[]` does not return activities that belong to an account, so the filter drops the events that her chart depends on.

The fix lies in the credential. To read an organization's sign-ins and sign-outs, she calls the feed with a key restricted to that organization. The `organization_ids[]` filter is still available for queries that do not need activities belonging to an account.